A support engineer at a chip design company is about to ask for a higher rate limit. Her transcript viewer makes only a few calls a minute, but one enormous session from a workstation keeps returning 429.

She should read the error code first. In Anthropic's Compliance API, `GET /v1/compliance/apps/sessions/local/{session_id}/messages` might return a "server busy reading large transcripts" 429 for a page of a very large session, with either `order` value. No other endpoint returns it. It is not a rate limit or a limit on her organization, and it does not mean any request budget was exceeded.

The status (429) and type (`rate_limit_error`) match real rate-limit responses, so neither tells them apart. The reliable test is whether `error.details.error_code` equals `transcript_read_server_busy`. The message text is a poor test because it might be reworded.